**Glossary of Java SDK terms for reading Claude batch output**

The Claude Message Batches API processes Messages API requests asynchronously. These entries define the Java SDK pieces that lead from a submitted batch to the model's text.

**`client.messages().batches()`** is the entry point for batch calls. Its `create(...)` method submits a batch, `retrieve(batch.id())` fetches the batch's current state, and `resultsStreaming(batch.id())` reads the results.

**`MessageBatch`** represents the batch as a whole. It supplies the ID through `id()` and the number of successful requests through `batch.requestCounts().succeeded()`.

**`MessageBatchIndividualResponse`** is the result of a single request within the batch.

**`StreamResponse<MessageBatchIndividualResponse>`** is what `resultsStreaming(...)` returns. A program opens it in a try-with-resources statement after the batch has ended and walks it with `results.stream().forEach(...)`.

**`succeeded()`**, reached as `response.result().succeeded()`, holds the model's reply when that request was successful.

**Content block** means one item in `ok.message().content()`. Calling `block.text().ifPresent(...)` runs code only for text blocks, and `text.text()` yields the words.

The terms combine as follows for a batch that has already ended:

```java
System.out.println("Succeeded: " + batch.requestCounts().succeeded());

try (StreamResponse<MessageBatchIndividualResponse> results =
        client.messages().batches().resultsStreaming(batch.id())) {
    results.stream().forEach(response -> {
        String id = response.customId();
        response.result().succeeded().ifPresent(ok ->
            ok.message().content().forEach(block ->
                block.text().ifPresent(text ->
                    System.out.println(id + ": " + text.text()))));
    });
}
```

This snippet prints successful replies only. A complete handler also checks `errored()`, `canceled()` and `expired()` on `response.result()`.